**Q: I assumed `microsoft-skill-creator` in Claude's Microsoft Docs plugin just saves a static local copy of the docs. Is that what it produces?**

No, local material is only one part of the result. The `microsoft-skill-creator` skill helps you build custom hybrid knowledge packages for specific Microsoft technologies. A package is hybrid because it combines two things: local reference content and dynamic documentation lookups. It is one of three skills in the Microsoft Docs plugin, which connects Claude to the official documentation on learn.microsoft.com; the other two skills are `microsoft-docs` and `microsoft-code-reference`.